**Access, network limits and content under the shared responsibility model**

The shared responsibility model for MCP tunnels on Claude Platform (research preview) gives Anthropic control of tunnel access and the job of ensuring that Claude sends requests only to tunnels your organization owns. Your organization limits network access for the proxy and the Model Context Protocol (MCP) servers and adheres to the deployment guidance. It also answers for all content and traffic that pass through the tunnel, including compliance with applicable third-party acceptable-use policies, Cloudflare's among them.